**Q: What happens to files we already have if I drop the review expiry from the default to 365 days? This is Enterprise Frontier Safeguards with our own Amazon S3 bucket.**

They fall under the new number too. In Enterprise Frontier Safeguards (beta) customer-owned storage on Amazon S3, `ReviewExpiryDays` (`review_expiry_days` in Terraform) is the number of days after which Safety Case files and your team's responses expire. A changed value isn't limited to future files: it also covers what is already in the bucket. Going from the default of 2,555 down to 365 can expire older files and remove earlier versions. Files also expire whether or not their review is complete, so ask your Anthropic account team before setting a low number.